`session_context.virtualAudioMic` is the field that attaches a virtual microphone to a Zoom Video SDK for Linux session, where `session_context` is the `ZoomVideoSDKSessionContext` used for joining. The Zoom plugin's Linux guide in anthropics/knowledge-work-plugins sets it before the join, together with two audio options: connect on and mute off. `MyAudioMic` is the guide's implementation of `IZoomVideoSDKVirtualAudioMic`.

```cpp
// Set before joining
session_context.virtualAudioMic = new MyAudioMic();
session_context.audioOption.connect = true;
session_context.audioOption.mute = false;
```